**Q: A customer says that our bot's tone shifted halfway through a chat. I suspect Claude's client-side fallback kicked in. What should I look at to confirm that?**

Start with the response object. Client-side fallback is the beta SDK middleware that retries a refused request on other Claude models you list, and it leaves traces in what comes back. The `model` field and the `fallback` blocks together tell you which models ran for that request, so save both if you want to answer questions like this later.

To find out whether the fallback credit was applied, read `usage.fallback_credit`. Make that check on a non-streaming response.